**Answer space and sentence support on a math worksheet**

Answers written as composed sentences call for `ruled: true`; otherwise a bare `answer_box` sizes itself to the grade band. A sentence support, plain text before the box, appears on just one problem, the one whose hard part is the writing move. Each practice problem k is grouped with its box:

```
group[ {type: from_shared, key: pk, label: "k"}, answer_box ]
```

The anchor-task warm-up precedes practice, and a page break separates practice from the exit ticket. This adaptable skeleton is the `id: "student_materials"` document in Anthropic's `k12-lesson-plan-creation` skill.